**Is `citations` optional on search results in Claude Managed Agents?**

*I thought I could leave it out.*

Not in Managed Agents. The general schema for `search_result` blocks (content blocks holding your own retrieved text with a source and title) treats `citations` as optional and disabled by default, which is probably where the idea comes from. Managed Agents requires the `citations` field on each block, and you set `enabled` to `true`:

```json
{
  "type": "search_result",
  "source": "https://example.com/article",
  "title": "Article Title",
  "content": [{ "type": "text", "text": "The actual content of the search result..." }],
  "citations": { "enabled": true }
}
```

Send blocks like this one in a tool result, such as a `user.custom_tool_result` event, because Managed Agents accepts them nowhere else. The resulting `agent.message` events still carry no citations.